For a leadership review, the gap between an optimistic and a pessimistic forecast should come solely from assumptions you are prepared to defend. That holds when all cases run on one driver tree. To get it from Claude, call for every case by name in a single run: base, upside and downside.